**Q: Do I have to commit to one Zoom chat API for my whole app, or can I mix the Team Chat API and the Chatbot API?**

You can mix them. The API Selection Guide in the team-chat skill of the partner-built Zoom plugin (anthropics/knowledge-work-plugins repository) says a single application can use both the Zoom Team Chat API and the Zoom Chatbot API, and it lists "I can only use one API per app" as a misconception. The Team Chat API sends messages as an authenticated user, while the Chatbot API sends them as your bot. Keep each API paired with its own authentication, though: User OAuth for `/v2/chat/users/...` and Client Credentials for `/v2/im/chat/messages`. The guide attributes most implementation issues to mixing user-type auth with bot-type endpoints, or the opposite.